Four ways of writing prompts for Claude each get their own lesson on Claude Academy: stating things clearly and directly, being specific, using XML tags for structure, and supplying examples. Anyone looking for these lessons in the course "Claude with Google Cloud's Vertex AI" will find them together in one module, which is titled "Prompt engineering techniques".